`~~chat` stands for the chat tool that a user connects to the Customer Support plugin, which is part of the `anthropics/knowledge-work-plugins` repository. Slack is the server that the plugin includes for the chat category. The plugin's `CONNECTORS.md` lists a single other option there, Microsoft Teams. Since workflows in the plugin are described by category rather than by specific product, any MCP server in the chat category works.